# Where the MCP Inspector keeps credentials

The MCP Inspector, available as a web client, a CLI and a TUI, separates configuration from credentials. Its files `mcp.json`, `client.json` and `oauth.json` can be shared, committed or synced without leaking the credentials below, because those go to a separate place called the secret store.

Three groups of values live in the store:

- OAuth tokens that the Inspector acquires: access tokens, refresh tokens and identity provider (IdP) session tokens.
- Client secrets: the OAuth client secret of each server, and the enterprise IdP client secret entered in Client Settings.
- The `env` values of every stdio server. Saving an entry leaves each key in `mcp.json` with an empty value and sends the real value to the store.

One field is not covered. A server's `headers` are written to `mcp.json` exactly as entered, so a credential placed in a header remains in that file.

Each Inspector process chooses its store a single time, when it first needs one. For the web backend that moment is startup, and for the CLI and TUI it is first use. Every client follows the same sequence:

1. If `MCP_INSPECTOR_SECRET_STORE` is `keyring`, `file` or `memory`, that store is used and no probe runs.
2. Otherwise the process probes the operating system keychain and uses it when reachable.
3. If the probe fails, the process takes a fallback and announces it on stderr.

Most desktop installs end at step 2. The keychain is Keychain on macOS, Credential Manager on Windows, and the Secret Service on Linux (libsecret, such as GNOME Keyring or KWallet). Entries are filed under the service name `mcp-inspector`, and they are still there after a restart.